**My context budgeter scores each thinking block and re-picks the best ones per request. Sound design?**

With preserved thinking on the Claude API, it isn't. Each replayed `thinking` block has a `signature` that records the conversation before it and the previous thinking block, and your picker breaks that record in two ways.

When it skips a low-scoring block in the middle of the history, every thinking block after the gap becomes invalid. When a block that it skipped earlier scores well again and returns, the blocks that Claude produced during its absence become invalid.

Replace the scoring with a positional rule: remove from the oldest end, from the newest end, or remove everything, so that the kept blocks form an unbroken run. Record what you removed and leave it out of later requests.